The mid-conversation system message, a `role: "system"` entry that an application adds to `messages[]` in the Claude API to pass along an operator instruction, requires no beta header. What it does require is a Claude model and a platform that support it. Claude Sonnet 5 is an exception: the feature is not available on that model, and operator instructions for Claude Sonnet 5 go through the top-level `system` field instead. Claude Sonnet 5.5 and Claude Sonnet 5.6 both support the message.